The Custom tier is a Claude API usage tier with no monthly spend cap. Organizations on it arrange their limits with their account team, unlike Start, Build and Scale organizations, which each have a cap. The Claude Console also labels every organization **Custom tier** on Claude Platform on AWS and Claude Models on Google Cloud (Anthropic managed), where the Start, Build and Scale caps still apply.